**The `transport` field in `managedMcpServers`**

In Claude Desktop on 3P, `managedMcpServers` lists the MCP connectors that an organization deploys to users' devices. Every entry needs a `transport` field, with built-in servers as the only exception:

```json
[
  {
    "name": "internal-search",
    "transport": "http",
    "url": "https://mcp.example.corp",
    "oauth": true
  }
]
```

When a managed server is missing from the app and Claude Desktop reports a configuration error, the administrator should check that the server's entry includes `transport`.